A contractor is adding small-group sessions to a client's Windows conferencing app. She has seen snippets for each piece but wants one place where they are strung together in order, and she needs to know which SDK release that code was written against before comparing it with her own build.

The breakout rooms example for the Zoom Windows Meeting SDK covers both needs. It belongs to the meeting-sdk skill of the partner-built Zoom plugin for Claude, in the GitHub repository anthropics/knowledge-work-plugins, at `partner-built/zoom-plugin/skills/meeting-sdk/windows/examples/breakout-rooms.md`. The guide closes with a complete C++ workflow example made of four handlers: `OnInMeeting`, `OnCreatorRoleReceived`, `OnRoomsCreated` and `OnAttendeeRoleReceived`. Its last line says it is based on Zoom Windows Meeting SDK v6.7.2.26830, which is the version number she can check against the one her client uses.